**Pareto frontier in Claude API cost optimization**

The Pareto frontier is the set of tested configurations that no other configuration beats on both quality and cost. When tuning Claude API spend, each configuration that has been run against the project's eval becomes one point on a plot of eval score versus cost per task. The frontier taken from that plot is what the production cutover decision reads from. The cost axis measures cost per completed task rather than cost per token.